`MantleClient`, the Anthropic PHP SDK's client for the Messages-API endpoint on Amazon Bedrock, does not offer four Claude models: Claude Opus 5.6, Claude Sonnet 5.6, Claude Fable 5.2 and Claude Mythos 5.2. Code that uses this client has to name a different model. Claude Opus 5.5, for example, is requested on it as `model: 'anthropic.claude-opus-5-5'`.